In the Claude marketplace, the Verified developer tier marks plugins whose developers have had their identity verified by Anthropic. One plugin carrying this tier offers skills for Google Analytics 4 (GA4) and is filed under the categories Data, APIs and Databases. Made by Automations.app, it is called Google Analytics Skills – Automations.app.